# Where MCP servers run in a Claude Desktop SSH remote session

Claude Desktop can start a session on another machine over SSH. In such an SSH remote session, two machines take part: the device, where the app is open, and the host, which the user connects to. The Claude Code engine runs on the host. As a result, MCP servers (Model Context Protocol servers, which give Claude tools) and hooks may run in a different place than they do locally, and some of their files and secrets travel to the host.

The way a server was added decides its location. Two kinds stay with the device, either running there or being reached from there:

- managed MCP servers
- servers in a plugin in the `org-plugins` directory

Three kinds run on the host:

- servers in any other plugin that Claude Desktop copies to the host
- local servers that a user added under **Settings > Developer**
- servers in Claude Code's own configuration on the host, such as the SSH user's `~/.claude.json` or a project's `.mcp.json`

Two plugins in the same session can therefore behave differently. A plugin in `org-plugins` keeps its server on the device, while a plugin from elsewhere that is copied over starts its server on the host.

Location is one question, and whether a server loads at all is another. Four Claude Desktop settings govern loading: `isLocalDevMcpEnabled`, `managedMcpServers`, `allowedPluginMcpServers`, and `deniedPluginMcpServers`. They apply to a remote session in the same way that they apply to a local Code session.